A project on a `0.x` release of the Anthropic Python SDK moves to v1 by asking pip to upgrade the `anthropic` package to at least version 1 and below version 2:

```sh
pip install --upgrade "anthropic>=1,<2"
```

The upper bound `<2` keeps the install on the v1 line. Once the command has run, a type checker such as `pyright` or `mypy` reports almost all of the v1 breaking changes as errors, which shows where the project's code has to change.